**Getting a 400 after adding `inference_geo` to my agent's model object in Managed Agents. Value is "us". Why?**

Check the model first. In Claude Managed Agents, `inference_geo` pins the geography that serves the agent's model requests, and setting it on a model that doesn't support geographic inference pinning returns a 400 error. Your value is one of the two accepted ones (`"us"` and `"global"`), but that doesn't help when the model lacks pinning support.

Compare your `model` object with this shape:

```json
{"id": "claude-opus-5-6", "inference_geo": "us"}
```

If your model doesn't support pinning, either pick one that does or remove the field. With the field unset, each model request follows the workspace's default inference geo at the time it is served.